**List Vaults on Google Cloud (Anthropic managed)**

On Google Cloud (Anthropic managed), the beta List Vaults endpoint lives on the host `claude.googleapis.com`. The path includes the project, the `global` location and the workspace ID, followed by `/invoke/v1/vaults`. Authentication uses a bearer token printed by `gcloud auth application-default print-access-token`, and the request also sends the version and beta headers.

```bash
curl https://claude.googleapis.com/v1/projects/$ANTHROPIC_GOOGLE_CLOUD_PROJECT/locations/global/workspaces/$ANTHROPIC_GOOGLE_CLOUD_WORKSPACE_ID/invoke/v1/vaults \
    -H 'anthropic-version: 2026-10-21' \
    -H 'anthropic-beta: managed-agents-2026-04-01' \
    -H "Authorization: Bearer $(gcloud auth application-default print-access-token)"
```